Comparing the client ID in an incoming request from Claude with your Claude Console OAuth app's client ID would be a mistake, because they are two different IDs. Claude acts as an OAuth client of your connector's authorization server, and it sends the ID that your server uses for Claude. In the beta flow for signing up with Claude from a connector, that ID appears where the placeholder `CLAUDE_CLIENT_ID` stands:

```text
https://auth.example.com/authorize?response_type=code&client_id=CLAUDE_CLIENT_ID&...&idp_hint=claude
```